**I assumed any Claude model could back up any other. Is `claude-fable-5-1` fine as the named refusal fallback for `claude-sonnet-5-6`?**

No. For a `claude-sonnet-5-6` request, the array form of server-side refusal fallbacks (the form in which you list the model that re-serves a declined request) may name only two models, `claude-sonnet-5-5` and `claude-sonnet-5`. Fable and Opus models fall outside that list. A valid setup in the Anthropic C# SDK, on the `client.Beta.Messages` call, looks like this:

```csharp
Model = "claude-sonnet-5-6",
Fallbacks = new([new("claude-sonnet-5-5")]),
Betas = ["server-side-fallback-2026-07-01"],
```

If you'd rather not choose, `Fallbacks = new Default()` uses the recommended fallback for categories that have one. Both forms are beta and are documented only for the Claude API and Claude Models on Google Cloud (Anthropic managed).